**Validation functions and all-or-nothing scores**

Validation functions are the helpers behind code-based grading, which checks Claude's output with program code during a prompt evaluation. Each format type (JSON, Python, and regex) has its own separate function. Scoring is all or nothing. Output that parses successfully receives a perfect score of 10, and output whose parsing fails with an error receives a score of 0.